A product engineer at a company that ships a Model Context Protocol (MCP) client keeps a private list of what breaks when servers expose hundreds of tools. He wonders whether anyone is collecting such needs across vendors right now.

The MCP Progressive Disclosure Working Group is. This group explores how tools, resources, prompts and tasks might be organized beyond flat lists, and its work agenda includes an item called requirements alignment. Its status is In Progress, and all of the group's facilitators champion it. The work consists of reviewing approaches and identifying common requirements and gaps, which is where his list fits. If one of his concerns matches no current item, it may still be worth raising, since the agenda is not exhaustive and will evolve as the group finds new areas of interest.